**Q: A few laptops keep reporting skipped cleanup in Claude Code, with `skip_reason` set to `"settings_unknowable"` or `"settings_invalid_key_set"`. What do I do about it?**

Run `/status` in Claude Code on each affected machine and fix any settings error it reports. A later session can then run the retention sweep.

Both values come from the `claude_code.retention_sweep` OpenTelemetry event (v2.1.227 or later). `"settings_unknowable"` means Claude Code failed to read or parse a settings source, so `cleanupPeriodDays` or `desktopSessionCleanupPeriodDays` might hold a value it cannot see. `"settings_invalid_key_set"` means the settings have validation errors while one of those two keys is explicitly set. Falling back to the default there could delete files, or keep them, contrary to what that setting asks for, so Claude Code pauses.